Before his firm adds anything new to Claude, Tomás, a fund accountant, likes to see exactly which operations it brings. He wants to know whether fees, the ledger structure and income figures are among them.

The Hanover Park plugin for Claude, which connects Claude with a user's data in Hanover Park, provides 12 tools:

- `get_capital_activity`
- `get_fund_performance`
- `get_investor`
- `get_kpi_collection_status`
- `get_kpi_values`
- `get_portfolio_company`
- `get_user_context`
- `list_investors`
- `list_portfolio_companies`
- `get_management_fees`
- `get_chart_of_accounts`
- `get_profit_and_loss`

The last three names line up with what Tomás was checking for: management fees, the chart of accounts, and profit and loss. Ten of the 12 names begin with `get_`, and the remaining two, `list_investors` and `list_portfolio_companies`, begin with `list_`. Two of them concern KPIs (key performance indicators): `get_kpi_collection_status` and `get_kpi_values`.